**Q: Does Supermetrics use Claude internally too, or does it just sell a connector?**

Supermetrics uses Claude company-wide, according to Anthropic's case study on the marketing data company. Claude Code is the engineering default, and Cowork handles internal workflows, reporting and research. During an incident, Claude is the engineering team's first call, combing metadata and logs to find what broke and where. CTO Duleepa Wijayawardhana tied this internal use to what the company asks of its customers: "If we're asking marketers to trust AI with their decisions, we have to prove we trust it with ours first."